**Using skills from MCP servers on Bedrock, Vertex or Foundry**

Teams that run Claude Code on Bedrock, Vertex, Foundry or another cloud gained beta access to skills from MCP servers on December 14, 2026, with version 2.1.347. Two conditions came with it. The skills do not work in `claude -p`, and they depend on an admin's action. To enable them, the admin must open managed settings and give `disableDirectMcpSkills` the value `false`.